**Why an installed Claude Code plugin can't find `../shared`**

A plugin script that reads files above the plugin root, for example in `../shared`, comes up empty once Claude Code has copied the plugin. Files outside the plugin directory are left behind during that copy. Copying happens at install for every marketplace plugin other than the kinds loaded in place, and the session runs the copy rather than the original. The destination is `cache/<marketplace>/<plugin>/<version>/` under the plugins root.